Nightly, a newsroom's archive tagger sends thousands of articles to Claude over Amazon Bedrock (bedrock-runtime). A hand-written rule guesses from article length which ones deserve deeper analysis, and it guesses badly.

Adaptive thinking can replace the rule, since Claude weighs how complex each input is and whether reasoning would improve the answer. On Amazon Bedrock (bedrock-runtime) it is available through the Messages API on:

- Claude Fable 5.2, 5.1 and 5
- Claude Mythos 5.2 and 5.1
- Claude Opus 5.6, 5.5, 5, 4.8, 4.7 and 4.6
- Claude Sonnet 5.6, 5.5, 5 and 4.6
- Claude Haiku 5.5

Claude Mythos 5 and Claude Mythos Preview aren't listed for this platform. The tagger sets `thinking` to `{"type": "adaptive"}`, and its parsing code has to handle responses both with and without thinking blocks.